**Q: `AADSTS53003` from the local Microsoft 365 connector in Claude Desktop on 3P. How do I get past it?**

`AADSTS53003` means Conditional Access blocked the request. A device-compliance policy is evaluating a sign-in that carries no device claim.

Tokens from brokered sign-in, which goes through the OS identity broker on Windows and macOS, do carry the device identity claim. A browser sign-in is blocked by device-based policies unless the browser itself provides the device identity.

Meet the brokered sign-in requirements for the platform, then restart Claude Desktop. The restart matters because, with `microsoftAuthBroker` at `auto`, a connector that has fallen back to the browser stays on the browser flow until the app restarts.